The vendor-ai-review skill, from the ai-governance-legal plugin in Anthropic's claude-for-legal repository, tells Claude to start by opening the team's practice profile and confirming that the vendor governance positions in it are populated. The profile is this file:

```
~/.claude/plugins/config/claude-for-legal/ai-governance-legal/CLAUDE.md
```

Claude is told to read two parts of it, `## Vendor AI governance` and `## AI policy commitments`. The second matters because vendor terms can't be consistent with a use restriction in the team's own policy if the team agreed to something different.